**Q: My understanding is that a Zoom Phone shared line group has one path for its policy and another for the policy settings under it. Have I got that straight?**

You have. The Zoom Phone API inventory in the partner-built Zoom plugin for Claude splits them across two paths, five operations in total:

```
GET    /phone/shared_line_groups/{sharedLineGroupId}/policies    getSharedLineGroupPolicy
PATCH  /phone/shared_line_groups/{sharedLineGroupId}/policies    updateSharedLineGroupPolicy
POST   /phone/shared_line_groups/{slgId}/policies/{policyType}   addSLGPolicySubSetting
PATCH  /phone/shared_line_groups/{slgId}/policies/{policyType}   updateSLGPolicySubSetting
DELETE /phone/shared_line_groups/{slgId}/policies/{policyType}   removeSLGPolicySubSetting
```

The group's policy is read with GET and updated with PATCH on `/policies`, where the group parameter is named `sharedLineGroupId`. Policy settings are added with POST, updated with PATCH and deleted with DELETE on `/policies/{policyType}`, where the group parameter is named `slgId`.